**Worked Example: From Bug Report to Release Notes with the Shortcut Plugin**

This example follows a developer through a week with the Shortcut plugin for Claude, using requests that the plugin's marketplace listing suggests.

At the start of the week she asks Claude what's left in her current sprint, and then asks it to find the open bugs assigned to her. When a new bug report arrives, she asks Claude to file a story from the report and add it to this sprint.

Filing a story means creating something in Shortcut, and the listing names nine tools that create things. Four of them concern stories: `create_story`, `create_story_checklist_item`, `create_story_comment` and `create_story_link`. Two concern epics: `create_epic` and `create_epic_comment`. The remaining three are `create_doc`, `create_iteration` and `create_label`.

By midweek her teammates have commented on the new story, so she asks Claude to summarize the discussion on it.

She then moves to Claude Code to write the fix. The listing describes three steps for that setting, and she takes them in order:

1. She pulls up the story she is working on.
2. She gets the story's suggested branch name.
3. She moves the story to Done when she ships.

Her last request comes at the end of the week, when she asks Claude to draft release notes from everything her team finished that week.